**A colleague in our procurement office mentioned Tango for Claude. I had assumed it was aimed at people like us who work in federal procurement. Have I got that right, and what is it supposed to do for us?**

You have it right. The Claude marketplace listing for the Tango plugin names procurement professionals as the people it is meant to help. In the listing's words, the Tango server "gives AI agents access to reliable, LLM-friendly federal procurement competitive intelligence so that procurement professionals can focus on delivering on mission." LLM stands for large language model. The AI agent is what accesses the data through the server, and the intended benefit goes to the procurement professional. "Reliable" and "LLM-friendly" are the listing's own descriptions of the data.